**Which ID comes first when acting on one memory**

Although the URL for a single memory, /v1/memory_stores/{memory_store_id}/memories/{memory_id}, contains two IDs, the Anthropic TypeScript SDK expects the memory's own ID as the first argument when reading, changing or removing it. Passing the store's ID in that position is a mistake. The read (GET) is `client.beta.memoryStores.memories.retrieve`, the change (POST) is `update`, and the removal (DELETE) is `delete`. These are beta calls on the SDK client `client`, with `params` standing for request parameters. Only the removal returns a different type.

```ts
client.beta.memoryStores.memories.retrieve(memoryID, { ...params }); // -> BetaManagedAgentsMemory
client.beta.memoryStores.memories.update(memoryID, { ...params });   // -> BetaManagedAgentsMemory
client.beta.memoryStores.memories.delete(memoryID, { ...params });   // -> BetaManagedAgentsDeletedMemory
```